**What the Campaign Monitor connector for Claude can and can't reach**

The plugin that links Claude to the Campaign Monitor marketing platform works with campaigns and audiences, and its marketplace listing sets limits on both. The table places each ability beside the limit that applies to the same subject.

| Subject | Available | Not available |
|---|---|---|
| Campaigns | Opens, clicks, bounces and unsubscribes for any sent campaign, the content that went out, and a screenshot | Sending or scheduling a campaign; seeing who opened what |
| Lists | The user's lists, their custom fields and segmentation options | Subscribers' names and email addresses; exporting subscriber data |
| Segments | A preview with an estimated size, saved after the user approves | Changing subscribers |
| Account | What the user can already see in Campaign Monitor | Anything outside that view; changing billing |

Two requests show where the line falls. "Summarise my last four campaigns and tell me what's working" can be answered, because the connector reads the results and content of sent campaigns. Asking which named people opened those campaigns can't be answered, because personal information about individual subscribers is hidden from the connector.

Segments, meaning groups of subscribers picked out by a condition, follow the same pattern. For "Build a segment of subscribers who haven't engaged in 90 days," the plugin estimates how large the group is and waits for approval before saving it. It can't export the subscriber data behind that segment or reveal the addresses in it.